Marisol supports forty analysts who each need a token to reach the company's LiteLLM gateway from Claude in Excel. Her draft plan creates one key under her own admin account and stores it in an extension attribute for everyone.

Both parts of that plan should change. For the Claude for M365 Office add-ins, she creates a LiteLLM virtual key for each user or team and gives users that key as the add-in's gateway token. Virtual keys need a database connected to the proxy, so she connects one first.

The keys must not be assigned to a proxy admin user, because a key owned by a proxy admin can call LiteLLM's admin endpoints. They also should not be stored in an extension attribute. The master key, which carries full admin access to the proxy, stays with administrators only.